An admin screen for a car-rental company should show a small change history of its booking assistant: one row per revision, with a timestamp. The developer was about to add a database table and write to it on every edit. Claude Managed Agents already versions each agent, since an update that changes the agent creates a new version, and the Ruby SDK can list them all by agent ID:

```ruby
rows = []
client.beta.agents.versions.list(agent.id).auto_paging_each do |version|
  rows << [version.version, version.updated_at.iso8601]
end
```

The method lives under `client.beta.agents.versions`, and `auto_paging_each` yields every version to the block. Each item exposes `version`, the version number, and `updated_at`, a timestamp that `.iso8601` turns into a standard date-time string. Those two values fill the two columns of the admin screen's history table.